In a pull request for a construction-bidding tool, a developer reroutes one contractor to a different workspace and also strips the per-customer identifier from its requests, reasoning that a downgraded account no longer needs it.

The reviewer approves the first change and rejects the second. Moving a customer off Enterprise Frontier Safeguards (EFS) on Claude Platform means sending their requests through the workspace without EFS while continuing to send the customer's user profile ID.

The destination depends on what the contractor gets next. A customer simply leaving EFS goes through the workspace without EFS. A customer moving to zero data retention (ZDR) goes through the workspace for ZDR traffic instead, unless the rules for stopping ZDR apply. Before the move, the team checks whether requests could be refused once approval ends, and asks the contractor first if it holds its own bucket.